**Fail open or fail closed? Which one do Inference hooks use when my endpoint returns an error?**

Your Claude Enterprise organization chooses, through its failure handling setting. The setting has two possible outcomes: block the request, or allow it to proceed without inspection.

It applies in three situations involving your AI security server, the HTTPS service that normally returns an allow or deny verdict: the server is unreachable, it returns an error, or it doesn't respond within the verdict timeout (5 seconds by default). If you choose to allow, affected requests go ahead without your server having inspected them. If you choose to block, they are stopped even though your server never issued a deny.